**Q: I'm not an admin anywhere. Is there any Claude Tag setup for the On-Call Kit I can do in Slack myself?**

Yes, once the Claude Tag app has been installed in your Slack workspace. Claude Tag is @Claude living in your channels, and without admin rights you can bring it into the on-call channel and into each alert channel you want it to watch by running this in each one:

```
/invite @Claude
```

You can also manage the channel's routines yourself: create them, list them, edit them and disable them. To see what already exists, ask in the channel, for example, "what routines are set up here?"